**Three worker cases on a self-hosted server**

Worker planning for a self-hosted Claude Managed Agents server comes down to three cases. If the workers started by the quickstart stack or the Helm charts meet your needs, there is nothing to install, and the environment is created for you too. If you want custom ones, reuse what works for self-hosted sandboxes. If your design starts workers from a webhook, change it, because this server emits none. The tools for the custom case are SDK workers and the `ant beta:worker` commands.